Two workloads can behave differently when each resubmits a JWT it has already exchanged through Claude Platform's Workload Identity Federation. If the token includes a `jti` claim, Anthropic treats the repeat as a replay and refuses it, because such a token gets one exchange per issuer. If the token lacks `jti`, the single-use check does not cover it. The issuer setting behind this behavior, which is on by default, is `check_jti`.